**`duration` on `wait` and `hold_key`**

`duration` is a value in seconds, capped at 300, used by two members of the Claude API computer use toolset `computer_toolset_20260801`. On `wait`, it sets the pause before the next action, for example while an application loads. On `hold_key`, it sets how long the key or combination named in `text` stays down.

```json
{
  "type": "tool_use",
  "id": "toolu_...",
  "name": "hold_key",
  "toolset_name": "computer",
  "input": { "text": "shift", "duration": 2 }
}
```